A market research agent works through many tool calls before it answers, and users stare at a spinner. The team wants a short status line instead, and has been guessing one from tool names.

Two beta values of Claude's thinking display setting fit this need. The setting determines what text the `thinking_delta` events carry when a Messages API response with thinking is streamed.

With `"updates"` (beta), the stream carries only the progress updates that some models write between tool calls. Only some models write them, so the team can't count on seeing updates from every model. With `"titles"` (beta), the stream carries short thinking titles that say what Claude is working on, at most one in each delta.

A running activity log between tool calls matches `"updates"`. A compact label that changes as the work moves along matches `"titles"`, with the text read from each delta's `thinking` field.